A support engineer named Tomás is writing a small script that looks up an agent called "My First Agent" on Amazon Bedrock. He is unsure what to put in the URL: the friendly name that his team uses or something else.

For the Get Agent (Amazon Bedrock) endpoint of the Claude API beta, the answer is the identifier. The path `/anthropic/v1/agents/{agent_id}` has one path parameter, `agent_id`, a string that is the unique identifier of the Managed Agents agent to retrieve. In the endpoint's example response, the `id` field is `agent_011CZkYpogX7uDKUyvBTophP` and the separate `name` field is `My First Agent`. An ID like that one goes into the path itself, not the query string:

```
GET /anthropic/v1/agents/agent_011CZkYpogX7uDKUyvBTophP
```

Tomás therefore has his script take the agent's ID as its input.